**Before and after: two architectures for Anthropic's test selection service**

Anthropic's test impact analysis service picks the tests to run on each pull request, using results recorded from earlier continuous integration (CI) jobs. The component that records results is the listener. Sachin Malhotra's article of September 14, 2026 describes the original design and its replacement.

| | Original singleton | Redesigned service |
|---|---|---|
| Where state lives | In the memory of one process | In a journal in an in-memory data store |
| Listener | Part of a single process | Stateless workers, horizontally scalable |
| Queued, unprocessed job-result events (hourly max) | A backlog built up most days and grew week over week | Flat after cutover and tuning |
| Cost | Less expensive to run | More expensive to run |
| Scaling and memory profiling | The team did not want to risk profiling it under heavy load | Much easier |

The flat queue came after some fine tuning. Two things needed sizing, the journal and the worker count, and Malhotra credits Claude with doing that work largely autonomously. At the time of writing he described the service as having remained stable since.

Malhotra draws two design lessons that match this contrast. One is to keep state out of the process from the start and to avoid a single instance for any critical service unless it and any canary changes can be measured; he says CI is evolving too quickly for another approach. The other concerns visibility. Under daily restarts, the old listener several times fell more than an hour behind and failed to record many job results. He advises confirming that as many CI jobs go out as come in, and more generally instrumenting services as Claude's eyes and ears, so that Claude can hill-climb and fix problems incrementally much better and faster than his team could by hand.